What happens if Zoom's notifications arrive late, or the receiver fails for a while? Hana, who leads operations for an online yoga studio, put that question to her contractor after the class schedule kept showing a session in the wrong state for part of an afternoon.

The contractor pointed to the orchestration guide in the partner-built Zoom plugin (anthropics/knowledge-work-plugins), titled "Meeting + Webhooks + OAuth Refresh Orchestration". In its design, webhooks, the events Zoom sends to the app's endpoint, normally drive updates: `WebhookIngress` validates and enqueues them, and `ProjectionWorker` applies them to meeting state. The guide recommends adding a reconciliation worker as well. That worker polls the meeting's status over Zoom's REST API, and the guide ties it to a condition: it polls if webhook lag or failures are detected. The studio's app can then get the current status by asking Zoom directly while the webhook path is behind or broken.